**Mounting two repositories in one session**

A Claude Managed Agents job that works across a frontend repository and a backend repository has two `github_repository` mounts, and credentials are needed for both. Repository access is configured on the individual mount, which makes it distinct from the MCP server credentials created with `vaults.credentials.create()`. Before starting the session, confirm that neither mount is missing its credential. The field that carries it is `authorization_token`, set once for every repo mount.